A net charge at pH 7.4 between −9.59 and 5.54 covers 16 marketed or clinical proteins; adding eight research proteins, for 24 in total, extends the lower end to −12.2 while the upper end stays at 5.54. The research proteins widen none of five other ranges: 0 to 9 liability motifs such as Asn-Gly, a charged-residue fraction of 0.13 to 0.34, an isoelectric point (pI) of 4.04 to 9.24, a mass of 6.5 to 38.4 kDa and a length of 58 to 363 residues. These computed figures come from the developability reference panel of the binder-gauntlet back-tests in anthropics/life-sciences.